The director of a permits office has two jobs waiting. The aging software that handles applications needs an overhaul, and her staff have a pile of documents saved on their computers to work through. She wonders whether one desktop product could help with both. Anthropic's announcement of July 7, 2026 names these two kinds of work. With Claude Code and Claude Cowork in Claude for Government Desktop, Anthropic says, a team can "modernize the software behind a public service or work directly with files on the desktop." The permit system is software behind a public service, and the saved documents are files on the desktop. This is Anthropic's own description of what a public sector team can do, and both tools were in public beta when it was published.